Weeks of a person's time, or days, or hours: end-to-end work of that size is where Claude Fable 5 is particularly effective. Jobs like these require output that stays useful deep into a run and instructions that are still followed late in a long, complex task. Claude Fable 5 delivers both in multiday, goal-directed runs. The capability is known as long-horizon autonomy, and it is an improvement relative to Claude Opus 4.8.